**What to send when retiring an environment**

Wen, a junior backend developer, is writing an HTTP helper to retire unused environments on the Claude API. She has stalled on the payload: should she post a JSON object containing the ID, or a flag of some kind?

The beta Archive Environment endpoint identifies its target through the URL. It takes one path parameter, `environment_id`, a string such as `env_011CZkZ9X2dpNyB7HsEFoRfW`. The documented examples send no request body at all, and the example for api.anthropic.com sets `Content-Length: 0`:

```bash
curl https://api.anthropic.com/v1/environments/env_011CZkZ9X2dpNyB7HsEFoRfW/archive \
    -X POST \
    -H 'Content-Length: 0' \
    -H 'anthropic-version: 2026-10-21' \
    -H 'anthropic-beta: managed-agents-2026-04-01' \
    -H "Authorization: Bearer $ANTHROPIC_API_KEY"
```

Wen's helper therefore places the ID in the path and sends an empty POST. She should pass the ID with care, because an archived environment cannot be used to create new sessions.